**Q: A teacher types "G5 U2 L3" for an OpenSciEd lesson. What should get sent to the Learning Commons Knowledge Graph?**

The expanded position, passed as `ordinalName`. Anthropic's `k12-lesson-differentiation` skill tells Claude to expand abbreviations before the call, so G5 U2 L3 becomes Science Grade 5, Unit 2, Lesson 3:

```
find_curriculum_lessons(author="OpenSciEd", ordinalName="Science Grade 5, Unit 2, Lesson 3")
```

This mode applies when the lesson's curriculum position is known, either because the teacher named the lesson by position or because the unit and lesson numbers are visible in an uploaded or fetched lesson. The skill describes `ordinalName` as the most precise lookup mode of `find_curriculum_lessons` and says to prefer it when it is available.